**Seeing what a Managed Agents memory store contains, in Python**

To check which documents an agent has saved, request a listing of its memory store, the beta Claude Managed Agents collection that survives between sessions. The server defines the ordering and keeps it stable. Each entry exposes a `path` and a `type`, and the entries are found in the page's `data` attribute. With `store` as an existing store object, the Python SDK call is `client.beta.memory_stores.memories.list`:

```python
page = client.beta.memory_stores.memories.list(store.id, path_prefix="/")
entries = [(item.type, item.path) for item in page.data]
print(entries)
```